For a language-study script, a developer wants to see flashcards scroll past as Claude writes them and also get the finished tool input at the end. Fine-grained tool streaming on the Claude API, which sends tool input unbuffered, covers both in the Python SDK. Loop over `stream` for fragments, then call `stream.get_final_message()`.

```python
client = anthropic.Anthropic()

with client.messages.stream(
    max_tokens=65536,
    model="claude-opus-5-6",
    tools=[{
        "name": "make_file",
        "description": "Write text to a file",
        "eager_input_streaming": True,
        "input_schema": {
            "type": "object",
            "properties": {
                "filename": {"type": "string"},
                "lines_of_text": {"type": "array"},
            },
            "required": ["filename", "lines_of_text"],
        },
    }],
    messages=[{"role": "user", "content": "Write 200 Spanish flashcards to cards.txt."}],
) as stream:
    for event in stream:
        if event.type == "input_json":
            print(event.partial_json, end="", flush=True)
    final_message = stream.get_final_message()

for block in final_message.content:
    if block.type == "tool_use":
        print(block.input)
```

The complete input is `block.input` on each block of `final_message.content` whose type is `tool_use`. The API does not validate the fragments, so partial or invalid JSON remains possible.